# Reading the MCP tunnel config keys by the question they answer

A Claude Enterprise MCP tunnel on Docker Compose runs a proxy (`mcp-proxy`), which has routes to your MCP servers, and a tunnel client (`tunnel-client`). The keys in the reference configs sort into five questions.

**Where does the proxy listen, and with which certificate?** In `config/mcp-proxy.yaml`, `listen_addr: ":8080"` sets the port. The keys `tls.cert_file` and `tls.key_file` point to `/data/tls.crt` and `/data/tls.key`.

**How does the client find the proxy and the tunnel?** Both answers are in `config/tunnel-client.yaml`:

```yaml
relay:
  tunnel_id: ${TUNNEL_ID}
  token_file: /etc/tunnel-client/connect-token
proxy:
  url: http://mcp-proxy:8080
  allow_non_loopback: true
drain_timeout: 60s
servers:
  - name: docs
  - name: search
```

The text `${TUNNEL_ID}` stays in the file literally. Do not paste your tunnel ID over it.

**Which servers are reachable?** A route pairs a name with a server's internal URL, and the stack needs at least one. The proxy holds the pair under `routes`, for example `search: http://10.0.12.7:9000`. The client repeats the name alone under `servers`. A name may contain lowercase letters, digits, and hyphens only.

**Which timeouts are set?** The proxy has `shutdown_timeout: 30s` and the client has `drain_timeout: 60s`. The reference Compose file gives each service a longer `stop_grace_period`: 35s for the proxy and 70s for the client.

**What happens to a key that the proxy doesn't know?** The reference proxy config contains `local_tunnel_client: true`, and with that setting the proxy refuses unknown keys in `config/mcp-proxy.yaml`.